**Q: I'm moving my personal Claude account into my company's Team organization next week. My custom skills come along automatically, right?**

They don't. Custom skills don't move when you migrate a personal account to a Team or Enterprise organization, so download any you want to keep before you migrate.

To save a copy of a custom skill you created or uploaded:

1. Find the skill in your skills list and click it to view the details.
2. Click the "..." button next to the toggle.
3. Select "Download."

Repeat this for each skill you want to keep, and finish before you start the migration.